**Q: I'm new to the beta Bedrock API in the Claude Platform docs. What does it cover, and do the URLs share a common start?**

They do. Every endpoint in the beta Bedrock API reference begins with the path prefix `/anthropic/v1/`. The reference covers seven kinds of object: agents, sessions, session events, session threads, memory stores, memories and memory versions. Three collections sit directly under the prefix:

```
/anthropic/v1/agents
/anthropic/v1/sessions
/anthropic/v1/memory_stores
```

The rest are nested inside those. Events and threads live under a specific session, as in `/anthropic/v1/sessions/{session_id}/events`, while memories and memory versions live under a specific memory store, as in `/anthropic/v1/memory_stores/{memory_store_id}/memories`.